Where does the secret go when your back end authenticates its app for signing in with Claude (beta)? It belongs in the request body, as HTTP Basic authentication is unsupported. The two fields used for signed-JWT authentication, `client_assertion` and `client_assertion_type`, are left out, and the secret takes their place. The name of the body field that holds it is `client_secret`.